**I'm clicking "approve" all day in Claude Code. Since my commands are sandboxed anyway, can I get fewer prompts?**

Yes, turn on auto-allow. It's a sandbox mode in Claude Code's Bash sandboxing that approves most sandboxed Bash commands for you, which reduces the number of permission prompts you see. You pick a sandbox mode by running `/sandbox`.

Auto-allow covers most sandboxed Bash commands, not all of them, so some prompts can still appear. It's also a different setting from auto mode, which is a permission mode in which Claude Code can approve commands without asking you. Commands approved by auto-allow still run inside the sandbox and stay under its limits on file writes and network connections.